Having a meeting's context in hand before its webhook events come in is the reason to call Zoom's REST API for the meeting details first. Those calls may fail transiently, which is the reason to add retry logic around them. Both recommendations appear in the best-practices list of "Meeting Details with Event Subscription", a use-case guide in the partner-built Zoom plugin kept in the anthropics/knowledge-work-plugins GitHub repository.